A many-step calculation where precision matters, or arithmetic on large numbers, is the kind of request that leads a supported model like `claude-opus-5-6` to run code. Analyzing data, parsing files, building visualizations, executing algorithms and running simulations do too, as do prompts that explicitly say "run," "compute," or "execute." What these share is a benefit from computation or file handling, and the feature Claude uses for them is the Claude API's code execution tool, provided it is included in the request.